**I changed the default model in Claude Enterprise, so I assumed members can't use the other models anymore. Is that wrong?**

Yes, those are two different controls. **Default model** only sets the model that new conversations start on. The setting that determines which models are available at all is **Model access**.

In Claude Enterprise, Model access can be set for the entire organization or for a custom role. You could, for example, make one set of models available to a custom role used by your finance team and a different set available to another role. Because model choice affects spend directly, Model access is one of the model settings that shape how many tokens and how much budget work consumes, while spend limits decide where usage pauses.